**When one Experimental MCP extension outgrows a shared repository**

Suppose several Experimental Model Context Protocol (MCP) extensions share one repository, as they do in `experimental-ext-tool-annotations`, and only one of them asks to advance to Beta. That extension alone relocates to an `ext-<area>` repository, while its neighbors are left in place. The rule comes from SEP-3392, the Extension Lifecycle proposal created 2026-09-25. The same SEP assigned the Experimental stage, with nothing moved, to `experimental-ext-tool-annotations`, `experimental-ext-triggers-events`, `experimental-ext-variants` and `experimental-ext-interceptors`.